Hana is writing the failure-handling layer of a tool that manages project labels in her company's Claude organization, and she wants the full set of documented failures before designing her branches.

The Claude API's beta Project Tag Keys reference documents seven error codes: `tag_key_archived`, `tag_key_not_list`, `tag_value_archived`, `tag_value_not_on_list`, `too_many_listed_tag_values`, `too_many_unlisted_tag_values` and `unknown_tag_key`. All seven use HTTP status 400, so the status alone cannot tell them apart and her code has to branch on `error_code`.

Each error has its own `details` object that carries the `error_code`. For `tag_key_archived` the object is `BetaTagKeyArchivedErrorDetails`, holding `error_code: "tag_key_archived"`. The rest follow the same pattern, for example `BetaUnknownTagKeyErrorDetails` for `unknown_tag_key` and `BetaTooManyListedTagValuesErrorDetails` for `too_many_listed_tag_values`.